**Where does the `ValueError` come from when streaming tool input in Python?**

*After enabling `eager_input_streaming`, I occasionally crash with `ValueError`. My handler only covers `get_final_message()`.*

The handler is too narrow. Eager input streaming lets the Claude API send tool input without validating it, and when the Python Claude SDK meets JSON it cannot parse at all, it raises `ValueError` from the stream iterator. Wrap the entire `with` block:

```python
try:
    with client.messages.stream(...) as stream:
        message = stream.get_final_message()
except ValueError:
    ...  # re-issue the request, with a retry cap
```

If you move to an SDK tool runner (beta), the same parse error surfaces from the runner's iteration, so wrap that loop. Keep validating input against the tool's schema as well, because malformed JSON often comes back as a truncated object with no exception.